To tell the Anthropic Python SDK which workspace to use with Claude Models on Google Cloud (Anthropic managed), you can choose between the environment and code. The environment variable is `ANTHROPIC_GOOGLE_CLOUD_WORKSPACE_ID`, and the constructor argument is `workspace_id`. Both apply to the `AnthropicGoogleCloud` class, which has beta status and whose extra dependencies are installed with `pip install "anthropic[google_cloud]"`.